**Q: To avoid confusing people with duplicates, can we delete the old connectors the moment the replacement for our beta MCP tunnel is live?**

Keep them until members have connected to the new ones. A replacement for a Claude Enterprise tunnel marked "This is a beta tunnel" has a new domain, which gives each connector a new URL, so old and new connectors overlap for a while.

An Owner first adds each new connector that wasn't added during setup. Members then connect again. After they have connected, an Owner goes to **Organization settings > Connectors** and removes each custom connector that points at the old domain.